Skills that members cannot use call for a fixed order of diagnosis in the Claude Plugins API: the version's content scan, then the plugin's installation settings, then the pin. A pinned plugin needs two actions, a new version and `served_version_id` set to that version, as neither uploading by itself nor re-selecting the current served version registers anything. An unpinned plugin needs the re-upload procedure for `registration_pending`. Both repair an unfinished skill registration, which any failed upload may leave behind and which the API reports in no field.